Picture a client that watches self-hosted Claude Managed Agents sessions and restarts any turn that stops on the tool use limit. It needs a session budget on each session it resumes, because without one the session's spending is unlimited. The condition it reacts to is a turn ending with `tool_use_limit_reached_error`, and the way it resumes is by sending a `user.message`.